**Output style frontmatter in Claude Code**

The frontmatter of a Claude Code custom output style is a YAML block placed between `---` markers at the top of the style's Markdown file. An output style is a set of instructions that sets Claude's role, tone, and response format for a session, and its frontmatter holds the metadata. Four fields exist: `name`, `description`, `keep-coding-instructions`, and `force-for-plugin`. None of them is required. Each field name is written in lowercase, with hyphens separating words.

```markdown
---
name: Diagrams first
description: Lead every explanation with a diagram
keep-coding-instructions: true
---

When explaining code, architecture, or data flow, start with a Mermaid diagram showing the structure, then explain in prose.
```